A marketing copy tool's operations team forwards every message from Anthropic into one chat channel, where nobody knows which ones need a reply or where to send it.

These messages are Safety Notices, readable through the Safety Cases API (beta, part of the Compliance API on Claude Platform). A Safety Notice concerns one or more Safety Cases, which are Anthropic's cases about flagged messages, or the organization as a whole. It can ask for an answer by a set time. The `kind.type` field gives the team something to route on:

- `response_requested` asks for a response, and the team answers by responding to the Safety Case.
- `warning` is a warning.
- `question` is a question, and the team answers by contacting its Anthropic account team.

Other kinds can be added, so the router should accept unfamiliar ones too.